A researcher at a museum has a list of links to specific pages. She does not need Claude to find them; she wants her app to have Claude read what is at each address and analyze it.

Anthropic's web fetch tool fits this job. In an update dated September 10, 2025 to its announcement of web search on the Anthropic API, Anthropic said developers could now add the web fetch tool to their requests, and Claude would fetch and analyze content from any webpage URL.

Web fetch followed the web search tool, which Anthropic introduced on May 7, 2025. With web search, Claude generates a query and retrieves relevant results. Web fetch starts from a webpage URL, which suits her list. Her developer adds the web fetch tool to the app's API requests.